Binding to `127.0.0.1` limits who can reach a Claude Code channel server, the local MCP server that pushes events into a Claude Code session, but it does not close the port completely. Other machines are shut out. A web page open in a browser on the same machine can still send requests to it. For that reason the HTTP handler should begin with `Host` and `Origin` checks and should refuse non-POST requests before anything reaches Claude. Channels are in research preview, and Team and Enterprise organizations must explicitly enable them.